A prompt might act differently once a codebase points at a newer Claude model. The candidates worth a second look are prompts that control length, prompts that trigger tools, prompts concerning subagents and prompts that concern instruction following. Flagging these four categories is called prompt-behavior tuning, and it is performed by `/claude-api migrate` in the `claude-api` skill bundled with Claude Code.